**I wrote a skill for Claude Code. Does it matter which folder I put it in, or will Claude just find it?**

The folder matters, because where you save a skill determines which Claude Code sessions load it. A skill is a directory containing a `SKILL.md` file of instructions, and you choose its home by who should get it:

- **Just you, in every project:** save it under your home directory, at `~/.claude/skills/<skill-name>/SKILL.md`.
- **Everyone working in one repository:** put it at `.claude/skills/<skill-name>/SKILL.md` in that repository and commit it.
- **A whole team:** distribute it through a plugin or through managed settings.

A release checklist specific to one codebase belongs in the repository, for instance, while a diff-summarizing skill you use everywhere belongs under your home directory.